The scoring window in Agent Battle, Anthropic's Claude Managed Agents Minecraft workshop, controls when results count. When doors open, the host puts the cast view at `EVENT_URL/` on the projector, and it displays the join QR code and steps until people start scoring. To start play, the host clicks Open window in `/admin` and picks a duration. Scores only count while that window is open. At wrap-up, clicking Close window freezes the board for the prize ceremony.